**Previewing an approval policy before enforcing it**

Before approval rules are enforced on a GitHub repository, a team can watch the result that they would produce on real pull requests. The **Claude Approvals** check reports the policy's would-be decision, while any Code Reviews and classifier runs that the policy starts are still charged, by tokens, to the organization's usage credits. This trial state is where setup of Claude Approvals (a Claude Ship public beta for Team and Enterprise organizations) starts. It is called observe mode and is written as `mode: observe` in the policy file.